In the retry function of a product-manual Q&A bot, one step offsets the cost of caching the long manual again on a second model. After the bot's first model changes to `claude-haiku-5-5`, the developer finds nothing for that step to use.

The step redeems fallback credit. On Claude Platform, when a safety classifier declines a request (`stop_reason` is `refusal`) and custom code resends it to another model, redeeming this credit avoids paying for a second cache write. Claude Haiku 5.5 is an exception: its refusals have no fallback credit.

The function should skip redemption when the refusal came from Claude Haiku 5.5, and cost estimates shouldn't assume the credit. Retrying remains possible through the bot's own code or client-side fallback (beta). Server-side fallback doesn't work for this model.